Reading through start-up output after an upgrade, an infrastructure administrator finds a boxed message in the text logs of the gateway he runs for his company's Claude Code users. It appears each time the gateway starts, and he wants to know what triggers it.

The trigger is the setting `access_control.allow_cidrs` being empty. The gateway already showed a start-up warning in that state. Claude Code 2.1.329 changed that warning into a notice shown at every start while the setting is empty, and in text logs the notice is drawn in a box. Its message is to never expose the gateway to the public internet.

The place for him to look is the value of `access_control.allow_cidrs`, since the notice is tied to it being empty.